# Per-tool policies on in-process MCP servers (TypeScript Agent SDK)

An in-process MCP server in the TypeScript Agent SDK is configured with an `McpSdkServerConfigWithInstance` object, which is what `createSdkMcpServer()` returns plus an optional `tools` list. Each entry in that list is an `McpServerToolPolicy`. An entry names one of the server's tools and sets the permission policy for calls to it.

```typescript
type McpServerToolPolicy = {
  name: string;
  permission_policy?: "always_allow" | "always_ask" | "always_deny";
  org_max_permission?: "allow" | "ask" | "blocked";
};
```

The `name` field takes the bare name that was given to `tool()`. A tool that appears elsewhere as `mcp__records__delete_record` is written here as `delete_record`, with no `mcp__<server>__` prefix.

The type accepts two settings that have no effect on an in-process server. The first is the value `always_allow`, which is ignored. A tool that should be pre-approved belongs in the `allowedTools` option instead. The second is `org_max_permission`, a per-tool ceiling of `allow`, `ask` or `blocked` that an organization admin sets. An in-process server ignores that field too, so it should stay unset. The working choices are `always_ask`, which requires approval for Claude's calls, and `always_deny`, which blocks them.

Two minimum versions apply to the list: Agent SDK v0.3.301 and Claude Code v2.1.301. The Claude Code requirement matters when `pathToClaudeCodeExecutable` points at a separately installed binary. An executable older than v2.1.301 disregards the list, so it enforces neither `always_ask` nor `always_deny`, and every call goes through the permission flow.